The same desktop agent, which exports floor plans from an architecture firm's drafting program, behaves differently in two offices after both switch to Claude Opus 5.5. The office on Amazon Bedrock keeps working, and the office on Google Cloud gets a 400 on every request.

Both offices send `computer_20251124`, the earlier tool for computer use (Claude operating a desktop through screenshots, mouse and keyboard). On the Claude API and Google Cloud, Claude Opus 5.5 accepts only the computer toolset, and `computer_20251124` returns a 400 there. Amazon Bedrock still accepts `computer_20251124` for Claude Opus 5.5, which explains the split.

The Google Cloud office replaces its tool entry with the toolset, which has no `name`, no display dimensions and no beta header:

```json
{"type": "computer_toolset_20260801"}
```

Its agent loop changes too: actions arrive as the `tool_use` block's `name`, and each `tool_result` echoes `"toolset_name": "computer"`.